Marta runs operations for a logistics firm. Her coordinators used to pass around status pages that Cowork kept on their laptops, and one morning they report that they can neither use nor share them. She asks the company's developer to find out whether someone changed an organization setting.

The developer can check the Compliance API at `GET /v1/compliance/activities`. The relevant organization setting is "Live Artifacts in Cowork", which decides whether members may use and share the pages Cowork saves on their computer. A change to it shows up in a `ClaudeOrganizationSettingsUpdated` activity as an `updates` entry like this:

```json
{
  "type": "cowork_live_artifacts_enabled",
  "previous_value": true,
  "current_value": false
}
```

That pair of values would mean the setting was switched off. Both value fields are optional and may be null, so the developer's script should not assume they are present.